The fto-triage skill in the ip-legal plugin of Anthropic's claude-for-legal repository tells Claude to always err toward over-flagging patents during freedom-to-operate triage. It frames the choice as two doors. Under-flagging a blocking patent is a "one-way door": a product launched, a deposition a year later, treble damages on the table. Over-flagging is a "two-way door," because the attorney can narrow the list in a read-through.